**Porting reference: session options across the Claude Managed Agents SDKs**

Teams that move session-creation code between languages meet the same options under different spellings. Three options on the create request for a Claude Managed Agents session (beta, header `managed-agents-2026-04-01`) are collected here. A session is an agent instance within an environment.

| Python | Java | PHP | C# | Go |
|---|---|---|---|---|
| `max_list_cost` | `maxListCost` | `maxListCost` | `MaxListCost` | `MaxListCost` |
| `async_tools` | `asyncTools` | `asyncTools` | `AsyncTools` | `AsyncTools` |
| `vault_ids` | `vaultIds` | `vaultIDs` | `VaultIds` | `VaultIDs` |

**`max_list_cost`** lives inside the optional `budget` object, next to a `type` whose only value is `limit`. It carries an `amount`, in US cents as a string (`"500"` is $5), and a `currency`, for which only `USD` is currently supported.

**`async_tools`** is switched on with `{"type": "enabled"}` at creation. The agent can then carry on working and respond to messages while its tool calls are still running. Enabling it changes how your client answers tool calls, so learn those changes before turning it on in a ported client.

**`vault_ids`** has a different spelling in every column, with capitalization separating Java from PHP and C# from Go. It is for agents whose MCP tools require authentication. Each ID points to a vault that stores OAuth credentials, and Anthropic takes care of token refresh, so the ported code needs no refresh logic for those credentials. The Python form passes a list, even when there is a single vault:

```python
vault_session = client.beta.sessions.create(
    agent=agent.id,
    environment_id=environment.id,
    vault_ids=[vault.id],
)
```

Moving to Amazon Bedrock is a larger change than moving between languages: most session samples need edits there, and some features don't apply.